When a Slack channel or a Google Drive file is closed to a person in the service itself, it stays closed when that person asks Claude for it. This follows from how connectors handle permissions: Claude takes on the access rights that each user already holds in the connected service. The rule changes when a custom connector is set up with a shared credential. In that case, anything the credential can access is reachable through the connector.